**Handover note to a new Admin**

You're taking over our unpublished Linked billing app in the Claude Console. Customers will link their organizations to it, and it will bill them for Claude API requests. This runs on Claude Platform OAuth, a Beta Service, so endpoints, parameters and behavior can change, and it might not be suitable for production use.

**How we pay matters.** We receive invoices from Anthropic for our API usage and never purchase prepaid credits. That arrangement is called invoiced billing, and it gives our app a shorter path than the one you may know from another organization.

**The empty homepage field is fine.** We haven't built a homepage, and we can publish without one. Don't ask the infrastructure team for a DNS record, since we prove no domain. Our redirect URIs don't need rearranging either, because the publishing rule for them doesn't apply to us.

**Confirm client authentication.** It has to be set up before publishing, and invoicing doesn't excuse us from it.

**Reading the status.** The [OAuth apps](https://platform.claude.com/customers/oauth-apps) page shows **Testing** today, which means we haven't published. **Active** means that the app is live and any eligible customer can link. Don't wait for **In review** in between: Anthropic doesn't review our app, and it's live as soon as it's published.

**The launch itself.** You need the Admin role.

1. Click **Publish app**.
2. In the dialog box, click **Publish app** again.

Both buttons carry the same label, so note which one you're on. After the second, the app is open to eligible customers.

**Afterward.** An edit is saved when you click **Save changes**. Expect no confirmation prompt, domain check or review.